A reply in a chat window is not yet a deck, a doc, a spreadsheet or a sent email, and the person who asked the question still has to do that conversion. Anthropic's product guide says most AI tools operate this way and labels them conversational. It uses that gap to introduce Claude Cowork, a version of Claude that the guide describes as "built for the work, not just the answer."